At an architecture firm, Claude may browse freely for research, but the office manager does not want it touching the payroll website. She has been asking colleagues to close that page before they start a task, and people forget.

Claude Desktop on third-party (3P) deployments has a key for this: `builtinBrowserBlockedDomains`, a string array available since version 2.2553.0. Claude may not open, read, or act on any listed site in the built-in browser. The block holds even if an entry in `builtinBrowserAllowedDomains`, the list of allowed sites, covers the same site.

```json
{ "builtinBrowserBlockedDomains": ["payroll.example.com"] }
```

Employees can still view the payroll site themselves. The app normally checks public addresses against Anthropic's site safety list, but a blocked site is refused before that check, so its address is never sent to Anthropic.